Reranking, a second pass in which a specialized model rescores retrieved chunks, was expected to raise Pass@10 from 92.34% with contextual embeddings alone to about 95% in the Claude Cookbook guide "Enhancing RAG with contextual retrieval" (September 13, 2024). Pass@10 checks whether the correct chunk is in the first 10 results. That additional 2-3% lowers retrieval failures from 7.66% to about 5%. The trade-off is latency: about 100-200ms more per query, depending on candidate set size.